Tickets reached the help desk at a hotel group a day after the administrator made Claude's Outlook access read-only: Claude still tried to create calendar events, and each attempt failed.

This is the expected result of revoking alone. With the remote Microsoft 365 connector for Claude Desktop on 3P, the write tools still appear in Claude Desktop after the write scopes (permissions such as `Calendars.ReadWrite`) are revoked in Microsoft Entra, and calls to those tools fail. Removing them from sessions takes a second step: blocking them in Claude Desktop. The administrator sets each write tool to `"blocked"` in the `toolPolicy` of the `m365` entry in `managedMcpServers`. This fragment blocks three of the write tools:

```json
"toolPolicy": {
  "outlook_send_mail": "blocked",
  "outlook_create_event": "blocked",
  "sharepoint_upload_file": "blocked"
}
```

Claude Desktop then removes each blocked tool from Claude's session.